Lucía freelances and signs in to Claude Code with an API key. Deep into a terminal conversation about a client's website, she wishes she could have it in the Claude Desktop app, and her workaround so far has been to paste summaries from one window to the other.

Claude Code 2.1.347 (December 14, 2026) added two entry points for people signed in with an API key or a Console account. Inside a running session, she types:

```
/desktop
```

The command asks her before it copies the session to Claude Desktop, so nothing is copied until she has answered. The other entry point is a flag that she uses from her shell:

```
claude --desktop
```

A colleague who signs in with a Console account has both options as well.